**`settingSources: ["user"]` in the Agent SDK**

Passing `settingSources: ["user"]` in TypeScript, or `setting_sources=["user"]` in Python, makes an Agent SDK session skip the working directory's settings, hooks, and `.mcp.json` servers. User-level hooks and MCP servers of the account that runs the process still run in that working directory. A user-level hook whose command is a relative path deserves attention: a command such as `./check.sh` runs the directory's own `check.sh`.